**Q: We've created an on-demand channel in Zoom Events and now need to manage what's in it. How do we see its videos, put more in, and take one out?**

The Zoom Events API has three operations for the videos in a Video On-Demand (VOD) channel:

```
GET    /zoom_events/hubs/{hubId}/vod_channels/{channelId}/videos
POST   /zoom_events/hubs/{hubId}/vod_channels/{channelId}/videos
DELETE /zoom_events/hubs/{hubId}/vod_channels/{channelId}/videos/{videoId}
```

Listing uses GET with the operation ID `ListVODChannelVideos`, and adding uses POST on the same path with `AddVODChannelVideos`. Deleting a video from the channel, `DeleteVODChannelVideo`, targets one video, so its path ends with that video's ID. All three require the hub ID and the channel ID. The Zoom plugin's Events reference, in Anthropic's knowledge-work-plugins repository, lists them relative to the base URL `https://api.zoom.us/v2`.